A hobbyist wrote a story-generating script a long time ago against Anthropic's older way of getting text from a model, and he has not touched it since. Now he is upgrading his Python packages and wants to know whether the script will still run.

If it uses the legacy Text Completions API, it will not work unchanged on Anthropic's Python SDK 1.0. That release removed the Text Completions API, which had long been deprecated, meaning marked for eventual removal. It is one of several long-deprecated pieces dropped in 1.0, which Anthropic labels a breaking release.

Before upgrading, he should search his script for calls to Text Completions. The migration guide for Python SDK 1.0 has before-and-after snippets for every change, including this removal, and he can use them to rewrite those calls.